Integrating several single-cell datasets from the command line means giving the output directory ahead of the data files, whereas transferring labels with scANVI puts the output directory last, after the reference model directory and the query file. The scvi-tools skill in Anthropic's Bio-Research plugin handles the integration task with `integrate_datasets.py` and the label transfer task with `transfer_labels.py`, invoked in this way:

```bash
python scripts/integrate_datasets.py results/ data1.h5ad data2.h5ad
python scripts/transfer_labels.py ref_model/ query.h5ad results/
```